Zip file in hand, Grace, a paralegal, opens the import dialog on her new computer and lands on a screen asking where the data should come from. She isn't sure which row applies.

In Claude for Government organizations that also have the import from Claude for Government Web (the web app), Claude Desktop's import dialog opens on **Choose where to import from**. For a zip file exported from Claude Desktop on another machine, Grace clicks **Choose file…** in the **From another computer** row. She then picks the zip file, selects **Continue**, and selects **Import**.

The web app import is a different route that brings only what was in the web app, not her work in Claude Desktop. The zip file import needs Claude Desktop 6.6395.0 or later on both computers, the same operating system, and her organization's permission.